The Flutter troubleshooting notes in the Zoom plugin's Video SDK skill record a version mismatch in the local Flutter package archive. The archive's filename indicated `2.4.0`, but `pubspec.yaml` and the changelog content showed `2.3.10` references. The Zoom plugin is a partner-built Claude plugin for planning, building and debugging Zoom integrations, kept in Anthropic's knowledge-work-plugins repository on GitHub, and it lists this finding in the file `deprecated-and-contradictions.md`.